"Do not restate or assess the mathematics yourself" is the instruction that limits Claude's closing message in the math-proof plugin's multi-agent skill. The mathematical verdict reaches the user as a quotation of the Status paragraph from the judge's finalize reply. Around it, Claude is told to report where proof.md is, the round count and the reason the loop ended, the counts of worker queries run, answered and left partial, and any replacement or raising of the goal. state.md is set to "phase: finished". This is how `/math-proof:siege` directs Claude to close a run.